`numbers.lookup` is the phone number lookup tool of the Sent connector for Claude, a connector for customer messaging on SMS, WhatsApp and RCS. A lookup checks a number's validity, carrier, line type, country, VoIP status and porting details. The connector's listing notes that each lookup is paid.